Your organization ID can be found in two places: the output of `ant auth status`, or the Claude Console's Organization settings page. A first run of the beta Anthropic Terraform provider needs it for the `organization_id` variable, passed through the environment variable `TF_VAR_organization_id`. After signing in and exporting that value, the usual three Terraform commands create the resources:

```bash
ant auth login
export TF_VAR_organization_id="<organization ID>"
terraform init
terraform plan
terraform apply
```